Owen, a freelance web developer, leaves his Claude Code conversation idle for twenty minutes at a time while clients call. He would like the cached part of the conversation to be kept for an hour instead of five minutes.

The setting he is after is the prompt cache TTL (time to live), and `CLAUDE_CODE_PROMPT_CACHE_TTL` chooses it in Claude Code v2.1.242 or later. Claude Code accepts only two values, `5m` and `1h`, so something like `30m` is not an option.

```bash
export CLAUDE_CODE_PROMPT_CACHE_TTL="1h"
claude
```

The choice covers the main conversation: interactive turns, `-p` turns, and SDK turns, plus the helpers that run inline with them. There is a cost for Owen to weigh, since the API bills 1-hour cache writes at a higher rate. The variable `FORCE_PROMPT_CACHING_5M` overrides his choice if it is also set.